**The Claude Code fix for empty Search results and failed config discovery**

Search returning no results and config discovery failing were two symptoms of an issue that Claude Code resolved on October 30, 2025. The remedy in version 2.0.30 was to drop a feature, namely support for custom ripgrep configuration. Users of the native build got an addition in the same version, which turned on MCP servers of the SSE type for that build.